**Troubleshooting: a Claude Code key was put in the wrong file**

Each Claude Code setting has a scope, which is the set of files it can go in. The settings files are user (`~/.claude/settings.json`), project (`.claude/settings.json`), local (`.claude/settings.local.json`) and managed (deployed by an organization). A short group of keys lives elsewhere, in the global config `~/.claude.json`. When a key seems to do nothing, check its location first.

**`/copy` still shows the picker.** The key that makes `/copy` take the full response without the picker is `copyFullResponse`, and it belongs in `~/.claude.json`. The same file holds `copyOnSelect`, which turns off the automatic copying of mouse-selected text in fullscreen rendering and agent view.

**Proposed changes open in the wrong place.** `diffTool` chooses between the VS Code or JetBrains diff viewer and the terminal. It is a global config key, as are `defaultToAgentsView` (a bare `claude` opens agent view in place of a new conversation) and `claudeInChromeDefaultEnabled` (Chrome integration is on at session start in the interactive CLI and the VS Code extension). Move these out of any settings.json file.

**Gateway headers are not generated.** `customHeadersHelper` runs your own command to produce rotating HTTP headers for a gateway. Project and local files are outside its scope, so place it in user or managed settings.

**The wait on forwarded dialogs has not changed.** `dialogExpiry` sets how long Claude Code waits for Remote Control or an SDK host to answer a forwarded dialog before canceling it. It too is limited to user or managed settings.